A personal-styling app is notified that a new container for its agent's long-term notes has appeared, though nobody on the team made one. Meanwhile the developer has waited in vain for a signal each time the agent saves a single note about a customer's taste.

Both observations fit Claude Managed Agents webhooks for memory stores (beta, on the Claude API and Claude Platform on AWS). Memory events exist only at the level of the store:

| Event | Trigger |
| --- | --- |
| `memory_store.created` | A store was created, by you or by an Anthropic-operated process that clones one of your existing stores. |
| `memory_store.archived` | A store was archived. |
| `memory_store.deleted` | A store was deleted. |

Such a clone can explain the unexpected creation event. The per-note signal will never come, as individual memories and memory versions emit no webhook events.